**Q: We pulled October's per-user Claude costs on November 1 for internal chargebacks, reran the same query three days later, and some amounts had shifted. When do the numbers stop changing?**

For October usage, they settle around November 7. Values in the legacy Claude Enterprise per-user cost report (`GET /v1/organizations/analytics/user_cost_report`) can be revised as late events arrive and reconciliation runs. That window stays open until about 7 days after the end of the calendar month the usage belongs to. The clock runs from the end of the month, not from the usage date, so even the values for October 1 can change until about November 7. Run your final pull after that point.